**What do I put in `tools` to give Claude a shell from Python?**

*I also have a TypeScript service and a few cURL scripts, so I'd like to know if the answer changes there.*

Declare the Claude API's bash tool, an Anthropic-defined tool that lets Claude request shell commands for your code to run. The `type` is `bash_20250124` and the `name` is `bash`:

```json
{"type": "bash_20250124", "name": "bash"}
```

In Python you pass that as a plain object. TypeScript, Ruby and cURL take the same plain object, so your other code needs an identical declaration. Leave out `input_schema`, because the schema for this tool is built into the model. The Go, Java, C# and PHP SDKs declare the tool with typed classes or structs instead.